`results_table()`, a Python helper in the Claude Cookbook's "Cost Optimization on the Claude API" notebook, accepts rows of `(label, trials)`. Each trial is a dict with `correct`, `n`, `per_task` and `turns`. For every configuration, the helper averages pass rate, cost per task and request count across trials. The first row's mean cost is the baseline (`base`), and later rows show their change as the percentage `cost / base - 1`.

```python
mean = sum(passes) / (len(passes) * n)
cost = sum(t["per_task"] for t in trials) / len(trials)
turns = sum(t["turns"] for t in trials) / len(trials)
delta = "—" if i == 1 else f"{cost / base - 1:+.0%}"
```